A nightly automation at Mateo's marketing agency adjusts workspace caps, and one run logged only "403" with nothing else to go on. His handler records the status number and discards the body. For the Claude API's Set Workspace Rate Limits endpoint, `POST /v1/organizations/workspaces/{workspace_id}/rate_limits/{rate_limit_id}`, the body can hold a more specific code. The endpoint can return the error code `sandbox_egress_restricted` with HTTP status 403, and that code is the value of `error.details.error_code` in the response body.

Mateo changes his handler to parse the body, read `error.details.error_code`, and log it next to the status, so a `sandbox_egress_restricted` failure is identifiable. He keeps a fallback branch as well, because this endpoint, like any method, can also return the general HTTP errors.